**Leading spaces and a list of stops on a tram display**

A tram depot's assistant on `claude-sonnet-5-5` updates LED signs through a tool with three inputs: a line number, a headline string and a list of stops. The developer wonders whether the system prompt should spell out how each kind of value is written.

The Claude API already gives those instructions. When a request has the `tools` parameter, the API constructs a tool use system prompt, and that prompt sets the argument format. String and scalar parameters, such as the headline and the line number, are specified as is. Lists and objects, such as the stops, use JSON format.

The prompt also notes that spaces in string values are not stripped, so any trimming the sign needs falls to the depot's code. It adds that the output is parsed with regular expressions and is not expected to be valid XML.